A vice president of engineering is under pressure from her board to give every developer an AI coding assistant by next month. She wants to know what actually changes in her engineers' jobs and whether speed of rollout is what decides the outcome.

Anthropic's article "How to scale agentic coding across your engineering organization" answers both questions. Agentic coding, in which tools such as Claude Code understand broader context and handle multi-step tasks, shifts software development "from writing every line to guiding implementation." As for pace, Anthropic says organizations that see good results focus on building foundations rather than rushing deployment. The article reports that teams who rush without proper planning encounter resistance, inconsistent results and difficulty demonstrating value. The foundations it names are a focused pilot group, internal expertise and supporting infrastructure, with deliberate expansion coming after them.